**If I add deny rules in the Enterprise Admin Console, do they overwrite the ones already in our laptops' Claude Code managed settings, or do both count?**

Both count. While a developer is signed in, a group of settings from the computer applies together with your console settings:

- `permissions.allow`, `permissions.deny`, and `permissions.ask`
- `deniedModels`
- `deniedMcpServers` and `disabledMcpjsonServers`
- `sandbox.network.deniedDomains`
- `sandbox.filesystem.denyRead` and `sandbox.filesystem.denyWrite`
- blocked marketplaces
- Auto mode's deny rules

There is one version exception. In Claude Code before 2.1.337, the computer's `permissions.allow` stops applying when the developer signs in.